To save money late in long sessions, a garden-design assistant hands the chat from Claude Fable 5.2 to Claude Opus 5 once the planting plan is drafted. Nothing errors, and the developer wants to know what actually survives the handover.

Claude Fable 5.2's reasoning does not. Claude Opus 5 can't read Claude Fable 5.2's `thinking` blocks, the content blocks that hold its reasoning. The API drops them before Claude Opus 5 receives the request, the request succeeds, and the dropped blocks aren't billed. Any router or fallback that moves a conversation this way should expect the turns after the switch to run without those blocks.

The opposite move behaves differently. Claude Fable 5.2 reads Claude Opus 5's blocks, so a conversation going from `claude-opus-5` to `claude-fable-5-2` keeps its earlier reasoning.